Several failed checks in **Test setup**, led by "Anthropic could not assume the verify role", don't always mean several problems with an Enterprise Frontier Safeguards (beta) bucket on Amazon S3. Suppose the AWS deploy completed with the **Connect storage** dialog's file or values, the account ID and region match, and the command ran unedited. All the failures may then share one cause that lies outside the setup files and requires no edit to them: an AWS organization policy refusing Anthropic.